An engineering manager sees that a developer's Claude Code sessions top out below the effort ceiling the company set. Managed settings, the values an organization deploys, normally override everything else, so she suspects a failed rollout.

The rollout may be fine. The cap is the `maxEffortLevel` key, and on Claude Code v2.1.267 or later the lowest cap found in any scope is the one that applies. A lower value in `~/.claude/settings.json`, `.claude/settings.json`, `.claude/settings.local.json` or the `--settings` flag wins even though the managed settings allow more.

To track it down, the developer can run `/status` to see the loaded files and search them for `maxEffortLevel`, and check how the session was launched. The same rule lets anyone lower their own cap without involving an administrator, while raising it above a lower managed cap isn't possible.